Priya is writing type definitions for her own implementation of the Model Context Protocol (MCP). She typed every request ID as an integer, and her parser broke the first time a message arrived with the ID `"req-7"`.

The MCP 2026-07-28 schema settles the question. `RequestId`, the uniquely identifying ID of a JSON-RPC request, may be a string or a number. `ProgressToken`, which ties progress notifications back to the original request, accepts the same two kinds of value. For arbitrary data, the schema defines `JSONValue` as a string, number, boolean, null, `JSONObject` or `JSONArray`.

```ts
RequestId: string | number
ProgressToken: string | number
JSONValue: string | number | boolean | null | JSONObject | JSONArray
```

Priya widens her ID and token types so that both `7` and `"req-7"` parse, and she adds null, nested objects and arrays to her generic value type.